**Deploying a new system prompt while conversations are live**

Shipping an edited prompt or tool list alters every conversation in progress, which can invalidate thinking on preserved thinking models like Claude Sonnet 5.6. The deploy that makes your code append-only may do this too. Give the update to new Claude API conversations only, and pin each live one to the `system` and `tools` from its latest request that succeeded, without rolling back further. When the release pulls a tool or revises an instruction for safety, live conversations need it as well: append a system message with the instruction, or a `tool_removal` block in a system message plus the required beta header.